**Logging in and calling a tool from the command line**

To prove that a protected Model Context Protocol (MCP) server works all the way from user login to a tool result, use one command that does both against the 2026-07-28 protocol:

```bash
npx @modelcontextprotocol/inspector --cli http://localhost:3000/mcp --transport http \
  --protocol-era modern \
  --client-metadata-url https://app.example.com/oauth/client-metadata.json \
  --method tools/call --tool-name add --tool-arg a=2 b=3
```

Selecting that protocol revision is the job of `--protocol-era modern`. Your Node.js version must be 22.23.4+, 24.22.1+, or 26.12.1+, and the metadata URL must be a document hosted by you. The tool being launched through `npx` is the MCP Inspector.